**Guessing at firewall rules, one at a time**

In a port authority's server room, an engineer loosens a firewall rule, restarts the install, and tries again. She wants Claude Enterprise members to query a berth-scheduling MCP server through an MCP tunnel, and trial and error has used up a morning.

The network requirements for Claude Enterprise MCP tunnels replace the guessing. They consist of three things: hostnames, ports, and forward proxy settings. She can check her firewall against the hostnames and ports, and use the forward proxy settings if her traffic leaves through a forward proxy.

Separate limits apply on the MCP server side. The tunnel stack's own proxy connects to MCP servers over IPv4 only, and only to addresses in an allowed range. For any other address it logs `IP validation failed`. The default allows only RFC 1918 private ranges.